**Q: I assumed the Claude Enterprise per-user usage report gives exactly one line per person, so I keyed a dictionary on the user. Now entries are overwriting each other. What did I miss?**

One row per user is only the unsplit case. In the legacy `GET /v1/organizations/analytics/user_usage_report` endpoint, the `data` array holds several rows for the same user as soon as `group_by[]` breaks usage out by a dimension or `bucket_width` breaks it into time buckets. Add the dimension or bucket to your key, or drop those parameters. Each row identifies its user in `actor`, which is always a `user_actor`. The rows arrive ranked by the `order_by` metric in the `order` direction. Calling the endpoint takes a Claude Enterprise plan and an API key with the `read:analytics` scope.